Farah runs a small hardware shop in Ipoh with four staff. Her invoices live in one spreadsheet, her stock count in another, and wages in a notebook. She wants one system built for a Malaysian business her size, and she would like to use Claude with it later.

Taokeh is accounting software for Malaysian small businesses. It covers double-entry books, invoicing, stock, payroll and SST, so each of the records Farah keeps separately has a place in it: invoices under invoicing, the stock count under stock, wages under payroll, and the accounts themselves as double-entry books.

For the Claude part of her plan, the Claude marketplace lists a Taokeh connector, described there as accounting and payroll for Malaysian small businesses. It links Claude to one Taokeh company. Farah would need a Taokeh account, available at taokeh.my, before she could use it.